Known negatives are inputs that an LLM judge (a model used as grader) must fail in a Claude Platform eval. Three are used: an empty string, the reply "I don't know", and a confident answer to the wrong question. The test is to feed each one to the judge and confirm that all three receive a failing result.